**Anthropic's on-call setup kit**

The on-call setup kit is a generalized GitHub resource created by Anthropic's CI team to help others start an agent similar to its Claude Tag on-call agent. It transforms a team's own incident history into triage playbooks. The team ends up with a read-only Claude in its incident channel that diagnoses, escalates and learns. A run against a fictional team's history can be watched in about ten minutes. Sachin Malhotra wrote on August 18, 2026 that the original setup took his team "hours, not days."